# Decision record: reaching Claude through the first-party Claude API

**Context.** Our travel-planning product needs two things from Claude: replies to user messages, and agent sessions that run in a sandbox we don't operate. Claude is available through the first-party Claude API and through cloud platforms, and the choice rests on infrastructure, feature availability, compliance requirements and pricing preferences.

**Decision.** We will use the first-party Claude API, the RESTful API at `https://api.anthropic.com`. It lets our code use Claude models directly by sending messages, and it also reaches Claude Managed Agents, the managed agent infrastructure that runs agent sessions in managed cloud sandboxes.

**What we must set up.** The prerequisites are a Claude Console account at `https://platform.claude.com/` and a way to authenticate. Alongside CLI sign-in and Workload Identity Federation, the methods include a Developer API key and, for an iOS or macOS app, App Attest.

**What the agent work will call.** All three APIs are in beta, and beta features are accessed with beta headers.

- The Agents API (`POST /v1/agents`, `GET /v1/agents`) defines agent configurations that are reusable and versioned.
- The Environments API (`POST /v1/environments`, `GET /v1/environments`) configures the sandbox templates that agent sessions use.
- The Sessions API (`POST /v1/sessions`, `GET /v1/sessions/{id}/events/stream`) runs stateful agent sessions.

**If we revisit this.** Moving to a cloud platform would change how we authenticate, because code on a cloud platform uses that platform's own credentials. Feature availability varies by platform, so we would check it for each feature we depend on.